**Q: I'm trying out Anthropic's Claude for Financial Advisors plugin and came across a prep doc for Jordan and Casey Miller. I assume that's an anonymized real client, and I could save it to my CRM as a test record?**

Neither assumption holds. The Miller demo document, a reference file of the plugin's onboarding skill, is labeled "Fictional sample client." It states that every name, figure and date in it is illustrative and drawn from no system, so it isn't a real household with the names changed. On saving it, the wording is explicit: "Nothing here was pulled from, or should ever be written to, any connected tool." A connected CRM is such a tool. The document is there to show what the `/pre-meeting` skill produces for a real household once your systems are connected.